**Q: For AI rights in a SaaS deal, doesn't Anthropic's review skill just check whether there's a training clause?**

It explicitly rejects that approach. The saas-msa-review skill in the commercial-legal plugin of the claude-for-legal repository calls AI/ML data rights the #1 emerging negotiation point in SaaS contracts and says the topic is more than a one-line existence check. It has Claude work through a seven-step decision procedure:

1. Explicit grant
2. Implicit grant via policy
3. Anonymization standard
4. Competitive contamination
5. Opt-out scope and durability
6. Output ownership
7. Downstream regulatory chain

Whether the contract expressly grants training rights is only the first of the seven.